The brand-review skill in Anthropic's Marketing plugin, which reviews content against brand voice and style guidelines, gives a fixed four-part format for documenting each chosen voice attribute. Under the attribute's name, "We are" states what the attribute means in practice, and "We are not" names a common misinterpretation to avoid. "This sounds like" supplies an example sentence that demonstrates the attribute, while "This does NOT sound like" supplies one that violates it.